The final text report of `/claude-api hillclimb`, the loop that tunes a Claude-powered app against a fixed eval, is short and gets written in parallel with the final `narrative.md` and `report.html`. It goes in the PR description when the user wants a pull request and in a markdown file when they do not. As a companion to `report.html`, it points there for per-case detail and for transcripts (full viewer) or trace files (lite), and it neither duplicates nor replaces that file.